Blocked before it is sent, or canceled after: those are the two ways a connector review request gets halted. Blocking comes from an organization data setting in the Claude Console, with a customer-managed encryption key, HIPAA readiness and zero data retention as examples; Anthropic support is the alternative route. Cancellation comes from an app review started by a change to your live server's OAuth app; ask again once it ends. The feature concerned is sign-up from your connector, the beta in which Claude shows **Continue with Claude** when someone adds your connector.